**Timeline: one price change through the commerce-agents merchant agent**

The reference merchant agent in the anthropics/commerce-agents repository stages a change, meaning it records a proposal, before anything goes live. A price change passes through these steps. Paths under `merchant_agent/` stand for `merchant-agent/core/merchant_agent/`.

1. **A tool returns the listing.** The gates in `merchant_agent/gates.py` let staging accept a listing or campaign id only if a tool returned it during this session. Had the change been a content edit, a `get_listing` read would also be required.
2. **The agent calls `stage_price_update`.** Like the other `stage_*` tools, it hands back the staged record and a note and emits a `change_update` event. The live price has not moved.
3. **Guardrails run for the first time.** `check_guardrails` in `merchant_agent/changes.py` executes at staging, through `ChangeLedger.stage` or the backend's equivalent. `max_price_delta_pct` is among its limits.
4. **The operator sees a preview.** With `stage_shows_preview` on, which is the default, staging emits the `change_preview` card. Displaying the card approves nothing.
5. **The host approves.** `require_host_approval` is `True` by default, so the change id has to be in `MerchantSessionState.approved_change_ids`. Host code alone writes that field, and typing an approval in the chat has no effect on it.
6. **The agent calls `apply_change`.** The id must be one that staging or `get_pending_changes` returned, a rule that `discard_change` follows too. `check_apply_change` reruns the guardrails under the config in force at that moment, and `apply_change` performs the platform write.
7. **The record remains.** Applied and discarded changes can still be queried as the audit trail. Each carries the operator from `MerchantSessionContext.operator`, which a production host derives from its authentication.